**Server details are undefined in one callback but not another**

Kenji copied a line from his hook code into his permission callback in a TypeScript Agent SDK app. The hook showed which MCP server owned a tool, but the copied line always gave `undefined`.

The two places spell the field differently. Both carry `McpServerProvenance`, the object that names the MCP server serving an `mcp__*` tool and says where its definition came from.

| Where | Field |
| - | - |
| `PreToolUse`, `PostToolUse`, `PostToolUseFailure`, `PermissionRequest` and `PermissionDenied` hook inputs | `mcp_server` |
| `CanUseTool` options | `mcpServer` |

Kenji needs `mcpServer` in `CanUseTool` and `mcp_server` in the five hooks. After that fix, his code still has to handle a missing value, because both fields are omitted for tools that don't come from an MCP server. Both fields also require Agent SDK v0.3.274 or later.